**`inference_geo` must agree across both lists**

`inference_geo` sits in the `model` of an agent definition and pins that agent's inference geography. In Claude Managed Agents (beta), once a lead agent or any agent it lists sets a pin, the lead and every entry in `subagents.predefined_agents` and `workflows.predefined_agents` must carry the same one. A team in which no agent pins a geography is valid too. Mismatches draw a 400 validation error. The check happens at two moments: when the agent is saved, and when an override sent at session creation changes any of the pins.